A 62% cut in cost per attempt, from $4.78 to $1.84 USD, was possible on Anthropic's internal coding benchmark without changing the model or adding subagents. The price was 9.1 percentage points of pass rate, which went from 72.1% to 63.0% across 134 repository tasks graded by hidden tests on Claude Managed Agents. Both results are for Claude Opus 5.5 running alone. The setting that changed was effort, moved from the model's default of `medium` down to `low`.